A data analyst at a publishing house is designing a table to hold his colleagues' course progress. Before he writes any columns, he has to decide what one row means: a person, a course, or a pairing of the two.

For Claude Academy courses, the Claude API's beta organization endpoints settle the question. The unit is the Academy Enrollment, and each one shows a member's progress in one Claude Academy course. The API represents it with the `BetaAcademyEnrollment` object, defined as "One member's record in one Claude Academy course."

The analyst therefore makes each row a pairing of one member and one course, with one row per `BetaAcademyEnrollment`. An editor with records in three courses takes up three rows. He gets the records from the beta endpoint `GET /v1/organizations/academy/enrollments`, which lists the enrollments of the organization's members.